**`--base-url` and `ANTHROPIC_BASE_URL` on Anthropic-managed Google Cloud**

`--base-url` and `ANTHROPIC_BASE_URL` aren't used when the `ant` CLI works with Claude Models on Google Cloud (Anthropic managed). The URL is overridden by a different pair: the flag `--google-cloud-base-url` or the variable `ANTHROPIC_GOOGLE_CLOUD_BASE_URL`. Whatever address that override names receives the Google token, so a value left behind from earlier work should be cleared:

```bash
unset ANTHROPIC_GOOGLE_CLOUD_BASE_URL
```